Sending `user.define_outcome` to a Claude Managed Agents (beta) session with async tools has two status-dependent results. While the session is `running`, the event isn't applied right away; it waits until the turn ends. While the session is at `requires_action`, the event gets a 400 error. An outcome evaluation follows the same clock as the held event and also waits for the end of the turn.